**Comparison: what Kepler measured across models**

Kepler, the startup behind the financial research platform Kepler Finance, benchmarked all frontier models. The results below are Kepler's, on its own workloads, as reported by Anthropic on April 30, 2026. That report does not say which Claude version was benchmarked; the pipeline it describes used Opus 4.7 and Sonnet 4.6.

| Situation | Claude | Other models |
|---|---|---|
| Straightforward queries | Comparable | Comparable |
| Long, multi-step plans with interdependencies | Held the plan together | Started taking shortcuts or losing track of constraints by the fourth or fifth step |
| A term with two possible meanings | Stopped and asked the analyst to decide | Most picked one meaning and kept going |

CEO Vinoo Ganesh summarized the second row: "On our workloads, Claude was the model that consistently held the plan together." He added, "Other models would start strong and then quietly drop a constraint by step five."

The third row, handling uncertainty and keeping humans in the loop, was the clearest difference. "That behavior matters more than any benchmark score," Ganesh said. "One wrong assumption early in a financial analysis breaks everything downstream."

A separate comparison concerns recall. Kepler trained its own specialized models for it, some with Claude as the foundation and some proprietary to Kepler. On tasks like mapping financial statement labels to standardized taxonomy codes, they scored 94% accuracy, against 38-46% for other models.

Comparison is also an ongoing practice. Within hours of Anthropic shipping a new model version, Kepler benchmarks it and learns which pipeline stages improve, which regress and which need prompt adjustments.